No Vibe account yet. My understanding is that I sign up with Vibe first and link it to Claude second. Correct?

That's the right order. Someone new to Vibe.co, the self-serve streaming TV advertising platform, first creates an account at vibe.co, and Vibe.co describes that account as free. The second step is connecting it to Claude from the Claude marketplace listing at claude.com/marketplace/plugins/vibe-co, which has an "Add to Claude" link. The Vibe login matters after setup too, since Vibe.co says Claude only sees the advertisers that the login can access.